While reviewing Terraform state, a site reliability engineer at a publishing house meets a value beginning with `slws_`. He had expected workspace identifiers to begin with `T`, as Slack's do, and he wonders what this one refers to.

It is the workspace's identifier as given in the `sources` schema of `anthropic_beta_claude_tag_slack_workspace`, a resource in the public beta Anthropic Terraform provider. That schema reports the settings level each setting comes from. For `enabled` (whether Claude is on) and `environment_id` (the environment Claude's sessions run in), the `slack_workspace` level exposes a read-only string named `slack_workspace_id`, which starts with `slws_`:

```
sources.enabled.slack_workspace.slack_workspace_id
sources.environment_id.slack_workspace.slack_workspace_id
```

Slack's own identifier for the workspace is a separate field, `slack.workspace_id`. That one starts with `T`, such as `T0123ABCD`.